A committed tokens-per-minute allowance on the Claude API can drain 10 percent faster than the raw token counts suggest. For instance, a request to Claude Sonnet 4.6 with 2,000 input tokens and 500 output tokens may use 2,200 and 550 tokens of Priority Tier capacity (the legacy tier for existing commitments). The cause is `inference_geo: "us"`, US-only inference, which is priced at 1.1x on Claude 4.6 and later models and counted at 1.1 tokens per token. In all other cases, an output token uses exactly one token of capacity.